# Questions and answers on CQL and macros in Confluence Cloud

The answers follow the API reference in the confluence plugin of Anthropic's claude-tag-plugins repository. CQL is Confluence Query Language, and storage format is Confluence's XHTML body format.

**Can CQL refer to the calling user or the current date?** It can, through functions. The query `contributor = currentUser() AND lastmodified >= now("-30d")` uses two. Besides `now()` and offsets such as `now("-7d")`, there are `startOfDay()`, `startOfWeek()`, `startOfMonth()`, `startOfYear()` and `endOfDay()`, along with `currentContent()`, `currentSpace()`, `favouriteSpaces()`, `recentlyViewedContent(limit, offset)` and `recentlyViewedSpaces(limit)`.

**Which fields can a query test?** People-related fields are `creator`, `contributor`, `mention`, `watcher` and `favourite`. Location is covered by `space`, `space.key`, `space.title`, `space.type`, `parent`, `ancestor`, `container` and `content`, the last being the containing content's ID on attachments and comments. Dates use `created` and `lastmodified`. The set also has `id`, `title`, full-text `text`, `label`, and `type`, whose values are `page`, `blogpost`, `comment`, `attachment`, `space` and `user`.

**Can a search find pages that use a macro?** The `macro` field does that.

**How is a macro written?** Storage format uses `<ac:structured-macro ac:name="...">`. An expand block looks like this:

```xml
<ac:structured-macro ac:name="expand">
  <ac:parameter ac:name="title">Details</ac:parameter>
  <ac:rich-text-body><p>Hidden content.</p></ac:rich-text-body>
</ac:structured-macro>
```

An `info` panel also uses `<ac:rich-text-body>`. The `code` macro takes a `language` parameter and a CDATA `<ac:plain-text-body>`, while `toc` is self-closing. Task lists have elements of their own: `<ac:task-list>` contains `<ac:task>` entries, each with `<ac:task-status>` (for example `incomplete`) and `<ac:task-body>`.